**`express.json` raw-body capture in the Zoom plugin**

The `verify` callback passed to `express.json` is how the Zoom plugin's distributed meeting fallback architecture reference (in `partner-built/zoom-plugin` of the `anthropics/knowledge-work-plugins` repository) keeps the unparsed request body. The callback receives the incoming bytes as `buf`, converts them to a UTF-8 string and stores them on `req.rawBody`. The reference marks this setup as required for Zoom webhook signature verification.

```ts
app.use(express.json({
  verify: (req: any, _res, buf) => {
    req.rawBody = buf.toString('utf8');
  },
}));
```